An apparel store manager tells the back-office assistant, "Put all sizes of the Trail Tee up 5%," and later wants to take the whole shirt off sale. Can both requests point at the shirt as one item?

Only the second can. In the merchant agent of Anthropic's commerce-agents repository, the shirt is a family and each size is a variant with its own id. A price update must name a variant. If it names the family id, the executor holds the write and points at the variant ids, so "all sizes up 5%" becomes one item per variant. A restock on a family id is held the same way. Pause or activate may name either a family or a variant; on the family id it takes every variant off sale or puts every variant back on.